**Q: Once the clinical trial protocol skill marks everything complete, we can start enrolling on that protocol, can't we?**

No. Even with all sections generated, the example metadata in Step 4 of Anthropic's clinical trial protocol skill labels the document a draft for planning purposes. The `notes` array in `waypoints/02_protocol_metadata.json` includes these entries:

```json
"DRAFT for planning purposes",
"Requires biostatistician review",
"Requires clinical expert review",
"Requires IRB approval",
"Requires FDA feedback"
```

Four things are therefore still outstanding: review by a biostatistician, review by a clinical expert, approval from an IRB (Institutional Review Board), and feedback from the FDA. The same notes record that the sample size calculation is finished and that final concatenation is pending in Step 5.